**Q: We're undoing the setup where our managed settings sit beside the Enterprise Admin Console for Claude Code in the terminal. Which keys do I touch first?**

Start with your organization's ID. In the managed settings on the computer, take that ID out of `forceLoginOrgUUID` or `allowedAdminConsoleOrgUUIDs`. If yours is the only ID there, delete the whole setting. Next, remove `enforceAnthropicSignIn` if you set it.

Two steps follow. Decide what to do with `parentSettingsBehavior`: keep it wherever another managed setting remains and Claude Desktop runs sessions on your provider, and remove it elsewhere if you set it for the console. Then ask developers to run `claude auth logout`, which also removes their other Claude Code logins.